**Support thread: leak cleanup after the upgrade has already happened**

> We upgraded self-hosted Claude Managed Agents on Docker Compose last week. Earlier we had rotated the encryption key because it might have leaked. Today we also found the server API key in our custom worker's environment, and that worker uses the `srt` sandboxing script. What remains to be done?

The rotation left one gap: a person with the earlier encryption key and an old backup can still sign workers' tokens. The signing key is normally replaced during the upgrade, right after the database backup. You can still replace it now. Stop running work first, then use the running stack's directory for every command:

```bash
docker compose stop cma-server

echo "DELETE FROM store_config WHERE key = 'worker_token_key';" \
  | docker compose exec -T postgres sh -c 'psql -U "$POSTGRES_USER" -d "$POSTGRES_DB"'
```

Every server must be stopped before the row is deleted. Start the new release again afterward, and it creates another key. Had you done this mid-upgrade, the commands would have run in the old directory, where the service is `cma-onprem` on 0.15.0 or earlier.

Your worker has two separate problems. Agents can read a server API key that sits in the worker's environment variable, so take it out of the worker first. Then replace it the way the sample server API key is replaced, and replace your environment keys as well.

The `srt` script could have let sandbox code read the environment key. Set up the script and its policy again from the documentation in the new archive before you issue a new environment key.

While you're there, search the server logs for `sk-ant-oat01-`. An environment key given to `cma-server-admin` in place of an ID might be logged, and each one you find needs replacing.